**Preflight for a Zoom Video SDK App in React Native**

The partner-built Zoom plugin in the anthropics/knowledge-work-plugins repository is a Claude plugin for planning, building and debugging Zoom integrations. Its skill for the Video SDK on React Native includes `RUNBOOK.md`, titled the Video SDK React Native 5-Minute Preflight Runbook. The file is a checklist meant to be used before deep debugging begins. It is a recommended operational convention rather than a required skill file, and the entrypoint of the skill is `SKILL.md`.

The checklist opens with the integration surface. A developer confirms that the app is a Video SDK custom session flow for React Native and not a Meeting SDK integration. The UI and the app's state should be driven by session events rather than by meeting semantics. Wrapper platforms, the runbook notes, also require checks that the JS/native bridge is synchronized.

Credentials come second, and the runbook names three requirements. The Video SDK app credentials, an SDK Key and Secret, are stored server-side. The backend generates a session JWT token. The session fields `sessionName`, `userName` and role type are resolved before the join.

The third check is the order of the lifecycle, which has four steps:

1. Initialize the SDK client or context and register event listeners.
2. Generate or fetch the session token from the backend.
3. Join the session and establish media streams.
4. Handle participant, media and control events while the session is active.

In this order, listeners are registered in the first step, ahead of both the token request and the join, and the token that step 2 obtains is the backend-generated JWT from the credentials check.